`aws bedrock put-project-data-retention-storage` is the AWS CLI command that saves a storage bucket and key on an Amazon Bedrock project. A platform, meaning a company that serves Claude to its own end customers through Bedrock, runs it while onboarding each end customer to Enterprise Frontier Safeguards (EFS). The setting belongs on that customer's project and not on the platform's AWS account. The storage configuration takes the key's ARN, the bucket's ARN and the ID of the account that owns the bucket.

```bash
aws bedrock put-project-data-retention-storage \
  --project-identifier "$PROJECT_ID" \
  --model-provider anthropic \
  --storage-destination customer_managed \
  --storage-configuration "kmsKeyArn=arn:aws:kms:us-east-1:111122223333:key/1234abcd-12ab-34cd-56ef-1234567890ab,s3BucketArn=arn:aws:s3:::amzn-s3-demo-bucket,s3BucketOwner=111122223333" \
  --region us-east-1
```